**Seeing every file that gets read**

Nadia counts file reads in her Claude Agent SDK code-review tool with a `PreToolUse` hook, a callback that sees tool calls. She wants a path typed as `@src/app.ts` to be counted like any other read, while keeping the skill list and file-changed notes.

Normally Claude Code expands an `@` file mention into file content. To stop only that expansion, she sets `CLAUDE_CODE_DISABLE_FILE_MENTIONS=1` through the `env` option, which requires Claude Code v2.1.299 or later. Claude then gets the mentioned paths plus a note to read them with its file tools, and her `PreToolUse` hooks see each file read as a tool call.

`CLAUDE_CODE_DISABLE_ATTACHMENTS` is the wrong switch for her. It also stops the expansion, sending mentions as plain text, but it turns off task list nudges, file-changed notes and the skill list too.